**I'm writing one wrapper for all Compliance API calls. What can I hardcode, and what should be configurable?**

Two things hold for every Claude Compliance API endpoint: the path starts with `/v1/compliance/`, and the request takes the `anthropic-version` header. Build both into the wrapper, and set the header to an available version such as `2026-10-21`.

Make the base URL and authentication configurable, because they depend on the organization. With a Compliance Access Key or an Admin API key, requests go to `https://api.anthropic.com` and the key travels in the `x-api-key` header. Organizations on Claude Platform on AWS or Claude Models on Google Cloud (Anthropic managed) use their platform's base URL and credentials to read the Activity Feed or call the Safety Cases API. Reading a flagged message takes an access token instead of a key.